**Q: I'm new to the Claude API and copied some Python that has `budget_tokens` in it. With Claude Sonnet 5.5 I get a 400 error about thinking. What should I change?**

Replace the whole `thinking` value with `{"type": "adaptive"}`, delete `budget_tokens`, and set an effort level through `output_config`. With the Anthropic Python SDK, the corrected call looks like this:

```python
import anthropic

client = anthropic.Anthropic()

response = client.messages.create(
    model="claude-sonnet-5-5",
    max_tokens=4000,
    thinking={"type": "adaptive"},
    output_config={"effort": "high"},
    messages=[{"role": "user", "content": "Explain quantum computing."}],
)
```

Adaptive thinking lets Claude Sonnet 5.5 choose how much to reason, and effort steers how hard it thinks. Start at the default, `"high"`. Drop to `"medium"` or `"low"` when latency and cost matter more than depth, and use `"xhigh"` or `"max"` for the hardest problems. Thinking tokens count towards `max_tokens`, so keep that limit generous.